**Q: If I become a Claude Community Ambassador and want to demo things live, do I have to pay for the API usage myself?**

Anthropic gives Claude Community Ambassadors API credits every month, and the stated purpose of those credits is to power Ambassadors' demos. Demos are a core part of the role: Ambassadors are expected to run live demos, prototype ideas and share what they know with the builders in their community. Anthropic frames this as staying sharp and teaching from experience, so an Ambassador builds with Claude, then shows and explains that work at local events, drawing on the monthly credits to do it.